**Q: OpenAPI schemas are just JSON Schema, right? So I can lift one from our spec and send it unchanged as the output format for Claude.**

Not unchanged. OpenAPI allows keywords that aren't part of JSON Schema, and those have to come out before the schema is used for Claude structured outputs, the feature that makes a response follow your schema. `nullable` is one such keyword. This property from a spec:

```json
{"type": "string", "nullable": true}
```

needs the OpenAPI-only keyword deleted:

```json
{"type": "string"}
```

Check nested properties for such keywords too. During the same edit, add `additionalProperties: false` to every object and remove any unsupported features, since those return a 400 error. The cleaned schema then goes in `output_config.format`.